Diego manages logistics and likes solving things himself. When the Claude pane in Excel asks him for a model name during sign-in, he copies an ID from a coworker's message and types it in. It doesn't help.

His company connects the Claude for M365 add-in through an LLM gateway set to `gateway_api_format: anthropic`. IT checks the gateway's `GET /v1/models` response and finds that it does list Claude models. The "Enter model name" screen appeared because the add-in's test requests to those listed models failed.

Typing an ID by hand usually doesn't help in this case, because the add-in replaces any ID that isn't on the gateway's list. The IT team has to make the fix: correct the list, or allow Diego's token to call the models on it. Entering an ID from IT is the option for a different case, when the list has no Claude models at all.